To keep track of a Zoom Cobrowse customer session, a backend usually stores an identifier (`session_id`), a generated PIN, an expiry timestamp and a status showing whether the session is `active` or `revoked`. These four pieces of data live together on the server. The Zoom plugin's cobrowse-sdk skill, in Anthropic's knowledge-work-plugins repository, calls this object the customer session record and lists it as the first thing created in the usual two-roles pattern, where the roles are customer and agent.